Developers at a fintech startup ask their administrator, Mei, why they cannot try the experimental scripting mode in their sandboxed coding sessions.

The mode is Code Mode, and in Claude Desktop on 3P the boolean key `codeModeWithSandboxEnabled` (since version 19.39161.0) lets people turn it on in Code sessions that use the sandbox. The key is not available in the Admin Console, so Mei would set it to `true` in an MDM profile, the local configuration file or a bootstrap server's response.

Before doing so she weighs the trade-off. In Code Mode, Claude's scripts run outside the sandbox. If a web page or file misleads Claude, a script could act with the user's full access and reach hosts outside `allowedEgressHosts`. Code Mode also stays off in some setups, such as connections through a gateway, a proxy or the Claude API.